**Topic finder: which part of the Bedrock Edition covers what**

Anthropic's Prompt Engineering Interactive Tutorial - Bedrock Edition, in the anthropics/courses GitHub repository, is meant to be taken in chapter order. This guide helps a learner locate a topic in its middle and later parts.

**For a single prompting technique, look at the Intermediate level, which has four chapters.**
- Keeping data apart from instructions: Chapter 4, Separating Data from Instructions.
- The format of output: Chapter 5, Formatting Output & Speaking for Claude.
- Step-by-step thinking: Chapter 6, Precognition (Thinking Step by Step).
- Examples: Chapter 7, Using Examples.

**For a complex prompt in an industry setting, look at Chapter 9, Building Complex Prompts (Industry Use Cases).**
- A chatbot built from scratch and legal services are covered as complex-prompt topics.
- Financial services and coding appear as exercises in writing complex prompts.

**For methods past ordinary prompting, look at the appendix, "Beyond Standard Prompting".**
- It covers chaining prompts and tool use.
- It also covers empirical performance evaluations and search & retrieval.

**To test a variation of a prompt, scroll to the bottom of the lesson.** Each lesson ends with an "Example Playground", an area for free experimentation with the lesson's examples. Editing a prompt there shows how Claude's responses change with the prompt.